While browsing raw entries for a hotel booking platform, a developer notices that older ones begin with byte `0x01` and newer ones with `0x02`. He drafts a migration script to recompute every stored hash in the newer format.

That script would be a mistake. The entries are leaves of the Access Transparency transparency log, in beta for eligible customers on the Claude Compliance API, and the first byte is the leaf's schema version. A leaf never changes or re-hashes after it is written, so it keeps its version permanently, and a single log can contain several versions.

Once the organization's log starts writing a version, every new leaf uses it until the log starts writing the next one. This holds even when an event has none of that version's optional fields: after the switch to `0x02`, an event without `user_profile_id` still gets a `0x02` leaf. His verifier should support both versions.